# Decision Review: Three Choices Behind Hostinger Horizons

Hostinger Horizons turns natural language prompts into working websites and web apps. Anthropic's case study of Hostinger shows three choices that shaped it. The judgments about Claude are Hostinger's, and no model version is named.

**Choice 1: Simplify the old platform or offer something different?**
Hostinger found that making its existing platform easier to use wasn't enough. The users it was losing wanted to describe a vision in natural language and have the site or app appear instantly, so the company decided on an AI-powered builder.

**Choice 2: Rebuild or combine?**
Horizons was not built entirely anew. Hostinger kept its existing infrastructure and paired it with Claude's code generation in a hybrid design. Prompt interpretation and the code for ready-to-launch website components come from Claude, while hosting, domains and professional email come from Hostinger's platform.

**Choice 3: Which model at the core?**
Hostinger put Claude there. Dainius Kavoliunas, Head of Product for Hostinger Horizons, explained: "Quality-wise, versus other models, we were blown away by the detail and scope of what Claude makes possible from a single API call."

**One capability, two effects.**
Hostinger links Claude's understanding of complex, multi-step instructions to two separate benefits. For users, the team found that it allowed results with near zero technical overhead. For Hostinger's own operations, Kavoliunas said it lets the team prototype and deploy new application templates in response to user demand. He said that integrating Claude significantly accelerated the Horizons feature development cycle, and he described this as a major competitive advantage.